A validation report for an organization plugin marketplace, typed as `PluginMarketplaceValidationReport`, can be obtained in two ways with the Anthropic Python SDK. For an archive, the request is a POST to /v1/organizations/plugin_marketplaces/validate_archive, made by `client.organization.plugin_marketplaces.validate_archive`. For a repository, the request is a POST to /v1/organizations/plugin_marketplaces/validate_repository, made by `client.organization.plugin_marketplaces.validate_repository`. Code that handles the result deals with one report type whichever method it calls.

```python
client.organization.plugin_marketplaces.validate_archive(**params) -> PluginMarketplaceValidationReport
client.organization.plugin_marketplaces.validate_repository(**params) -> PluginMarketplaceValidationReport
```